**Choosing a Claude Agent SDK API for multi-turn conversations**

An application that holds a conversation over several turns matches the V2 Session API of the Claude Agent SDK, the set of TypeScript functions named `unstable_v2_*`. Multi-turn conversation is one of the points that separates V2 from V1. A single prompt flow, by contrast, describes the V1 function `query()`. The hello-world-v2 example in anthropics/claude-agent-sdk-demos shows the V2 multi-turn case with this command:

```bash
npx tsx v2-examples.ts multi-turn
```